**Our agent's prompts are around 2,000 tokens. I've always assumed that's too small to cache on a Haiku model. Still true?**

That depends on which Haiku. Claude Haiku 4.5 has a minimum cacheable prompt length of 4,096 tokens, so a 2,000-token prompt falls short there. Claude Haiku 5.5 lowers the minimum to 512 tokens, which your prompts clear. The gap showed up in Anthropic's internal test of 79 scripted tasks run as Claude Managed Agents sessions on October 7, 2026. Claude Haiku 4.5 did not cache 80% of its requests, and every one of those had a prompt of about 4,100 tokens or fewer.